**Briefing: the Outliner plugin for Claude**

Outliner is a plugin listed in the Claude marketplace, at claude.com/marketplace/plugins/outliner. According to its listing, it brings content from six Apple apps into Claude: Notes, Reminders, Calendar, Contacts, Messages and Mail. The content in question is the user's own, and it reaches Claude by way of Outliner Pro on that user's Mac.

Several similar names appear in the listing, and each refers to something different:

- **Outliner** is the name of the plugin as it appears in the marketplace.
- **Outliner Pro** is what the plugin works through, and it sits on the user's Mac.
- **The `outliner` command** is how the plugin is used in Claude Code.
- **The Outliner connector** is how the plugin is used everywhere other than Claude Code.

The last two are the plugin's entry points. Which of them applies depends on where the person is working with Claude, with Claude Code on one side and all other places on the other. Outliner Pro on the Mac stands behind both of them.

The listing sums up the whole arrangement in one line: "Your Apple Notes, Reminders, Calendar, Contacts, Messages and Mail in Claude, through Outliner Pro on your Mac: the outliner command in Claude Code, the Outliner connector everywhere else".